No error appears when an unlinked account submits a thinking block that Claude Fable 5.2 or Claude Mythos 5.2 produced in a different account. The request goes through, but the model never receives the block, because the API discards it first. Only the original account and accounts linked to it can use the block. On the Claude API and Claude Models on Google Cloud (Google managed), adding the beta header `thinking-binding-controls-2026-08-01` reports each such drop in `input_transformations`, labeled `reason: "organization_binding_mismatch"`.